Calling a custom Agent Skill `claude-reports` breaks the Claude Skills API rules, since `claude` is reserved, as is `anthropic`. `DCF_Model` fails too, because only lowercase letters, numbers and hyphens are allowed, to a length of 64 characters. Those rules govern the `name` field in the YAML frontmatter of `SKILL.md`. An empty summary or one beyond 1,024 characters violates the rules for the `description` field, and XML tags are barred from both fields.